**When is it worth adding angle-bracket tags to a Claude prompt? What problem do they solve?**

XML tags address ambiguity. They help Claude parse a complex prompt, and they pay off most when instructions, context, examples and variable inputs sit together in the same text. Wrap each type of content in its own tag:

```xml
<instructions>Translate the input into French.</instructions>
<context>The text appears on museum exhibit labels.</context>
<input>{{LABEL_TEXT}}</input>
```

With this layout, the task, the background and the text to work on are each marked for what they are, which reduces misinterpretation. The advice holds for current Claude models, including Claude 4.6 and later and Claude Haiku 4.5.